An email that an end customer reads a few hours after you send it is a poor carrier for an enrollment link to Anthropic's Verification Portal, because the link lasts only about an hour from creation. Generate it on demand, at a moment like a button click inside your product. The Claude API response that delivers the link for the user profile gives the exact cutoff in `expires_at`.